**Our container already has nvm pre-installed with Node set up. I believe we can skip the separate Node.js feature when adding Claude Code. True?**

True. When a container already has Node.js installed, the `claude-code` Dev Container Feature from anthropics/devcontainer-features can be used directly, without adding the Node.js feature. Its README gives two examples of such containers: one based on a Node.js image and one using nvm. In containers with nvm pre-installed, the feature uses the existing Node.js installation. Your `devcontainer.json` then needs only the Claude Code entry:

```json
"features": {
    "ghcr.io/anthropics/devcontainer-features/claude-code:1": {}
}
```